Two checks and one fallback apply when an Admin API request to invite, promote, change or remove an admin fails without explanation. First, confirm that the credential is one allowed to manage admins (a federation rule token is not). Second, if IP allowlisting is on, confirm that an `ant` CLI token is being sent from an address on the list. Should both pass, managing admins through the API might not be supported for that organization, and the Claude Console is the place to try. This routine fits a 400 that has no `error.details.error_code`.